Prompts and tool descriptions can contain patterns written for older models, and Claude Code offers a way to audit them for such patterns. The tool for the job arrived in release 2.1.221 as part of the `claude-api` skill, where it is the subcommand named `prompt-audit`.